**First sign-in works fine, then Claude Desktop's bootstrap refresh dies with AADSTS90009. Our scope is `api://CLIENT_ID/.default`, which I thought was the standard form.**

The scope is the cause. When Claude Desktop authenticates to a bootstrap server (the endpoint you host for per-user configuration) in PKCE mode with Microsoft Entra ID, the `api://` form succeeds on the initial authorize request. It then fails on the refresh grant with `AADSTS90009` when the client and the resource are the same application.

Request the bare-GUID form instead, so the full scope reads `openid offline_access CLIENT_ID/.default`, with your client ID substituted. The registration still needs its **Application ID URI** set under **Expose an API**, because `CLIENT_ID/.default` does not resolve without it.